### Three dashboards, which interval for each?

*Hi all! I'm wiring up Claude usage charts and have three panels planned: a monthly summary for leadership, a view of how load moves through the day, and a zoomed-in panel for debugging. How fine should the data be for each one?*

Your panels map onto the three `bucket_width` values of `/v1/organizations/usage_report/messages`, the usage endpoint in the legacy Usage and Cost API for Claude Console organizations. A bucket is the fixed interval that usage gets aggregated into.

- The leadership summary fits `1d`, which is meant for weekly or monthly reports.
- The through-the-day view fits `1h`, which is meant for daily patterns.
- The debugging panel fits `1m`, which is meant for minute-level analysis.

Since these dashboards sound new, note that new integrations should use the Usage and Cost Analytics API (beta).